**Q: Am I right that the HTTP status on a failed Zoom API call only tells me the broad kind of problem, and I need the response body for the rest?**

Yes, that matches the troubleshooting checklist in the partner-built Zoom plugin (anthropics/knowledge-work-plugins), which reads three clues from a failed Zoom REST API call. The HTTP status code indicates the error category: auth, validation or server. The error message provides specific details. The Zoom error code, a number that Zoom returns beside the message, maps to a specific issue. An error body carries the last two clues:

```json
{
  "code": 300,
  "message": "Request Body should be a valid JSON object."
}
```

The checklist takes them in the order status code, message, Zoom error code, and they make up its first three steps.